**Q: What is Claude for Financial Advisors, and where does it run?**

Claude for Financial Advisors is a plugin listed on the Claude marketplace. It gives financial advisors ready-to-run workflows inside Claude Cowork. Those workflows draw live data from the tools the advisor's firm already uses, which the plugin reaches through third-party connectors. The included workflows cover tasks such as meeting preparation (`pre-meeting`), meeting follow-up (`post-meeting`), portfolio reviews (`portfolio-rebalance-review`), compliance work on client-facing content (`compliance`) and new prospect intake (`prospect-intake`). The plugin is for financial professional use only and is not investment, legal, or tax advice.